A result can point at a tool call that appears nowhere in the request's `messages`. First check whether the `tool_use_id` is simply incorrect and fix it if so. Next consider message threads: when a thread holds the call, the late result, a further result for an already answered call, belongs ahead of any text in the continue request's first message. Otherwise the messages with the call have been lost. In all three cases the Claude Messages API answers with the 400 error ``unexpected `tool_use_id` found in `tool_result` blocks``.